# Code Review: Tool Errors in a TypeScript MCP Client

This pull request runs Claude's tool requests against a Model Context Protocol (MCP) server and returns the results through the Messages API.

```typescript
const result = await this.mcp.callTool({
  name: toolUse.name,
  arguments: toolArgs,
});
toolResults.push({
  type: "tool_result",
  tool_use_id: toolUse.id,
  content: toolResultContent(result),
});
```

Here `toolUse` is one `tool_use` block from Claude, and `toolResultContent` is the helper that converts MCP content blocks to Messages API blocks.

**Comment 1: the error flag is lost.** When the tool itself fails, `callTool` does not throw. It returns a result with `isError` set. The Messages API spells the flag `is_error`, so add `is_error: result.isError === true` to the block.

**Comment 2: nothing catches `ProtocolError`.** That is the second failure mode. `callTool` throws it when the server rejects the call or when the result doesn't match the tool's output schema. As written, such a throw ends the query. The TypeScript client in the "Build an MCP client" tutorial (2026-07-28) sends both kinds of failure to Claude as a failed tool result, which lets Claude correct itself and retry. Each `tool_use` needs a matching result even when the call was rejected:

```typescript
} catch (error) {
  if (!(error instanceof ProtocolError)) throw error;
  toolResults.push({
    type: "tool_result",
    tool_use_id: toolUse.id,
    content: `Tool call ${toolUse.name} failed: ${error.message}`,
    is_error: true,
  });
  continue;
}
```

**Comment 3: keep the rethrow line.** Errors of other kinds, such as a closed connection or a timeout, should not be turned into tool results. In the tutorial client they end the query and are shown to the user, not to Claude.